**We're planning a rollout and I was told automatic retry on refusals is generally available for every Claude model. Can someone confirm?**

Neither part is right. Server-side fallback, where the API reruns a classifier-refused request on another model, is a beta (header `server-side-fallback-2026-07-01`). It's offered on two platforms, the Claude API and Claude Models on Google Cloud (Anthropic managed), with beta status on both.

Ten models support it:

- Opus: `claude-opus-5`, `claude-opus-5-5`, `claude-opus-5-6`
- Sonnet: `claude-sonnet-5-5`, `claude-sonnet-5-6`
- Fable: `claude-fable-5`, `claude-fable-5-1`, `claude-fable-5-2`
- Mythos: `claude-mythos-5-1`, `claude-mythos-5-2`

Compare the model IDs and platform in your rollout plan with those lists before you add the `fallbacks` field to requests.